Why would a Claude API call that gave the user nothing, or stopped in the middle, pass through error handling and retry logic untouched? Both mechanisms react to failures, and this call succeeded with status 200. The likely cause is a refusal, the outcome when a safety classifier declines the request. Such a response can end before its first output or at some point after output has started.